The working folder is optional in Claude Cowork's "Write in my voice" workflow, because the workflow runs almost entirely through connectors, which give Claude direct access to tools such as mail. A folder becomes useful for someone who would rather not connect mail. That person can export writing samples, such as sent emails and docs they are proud of, into a folder and point Claude at it instead.